A developer who submits a group of asynchronous Claude requests and then wants to stop the run can do so while the batch is still processing. The Message Batches API has a cancel endpoint for this. All that is needed is the batch's ID, which comes back at creation or from listing batches. In Python, pass that ID to `client.messages.batches.cancel`, and the batch object comes back:

```python
import anthropic

client = anthropic.Anthropic()
batch = client.messages.batches.cancel("msgbatch_01HkcTjaV5uDC8jWR4ZsDV8d")
print(batch)
```